A Sentry issue, a Linear ticket, a support thread or a PR can each be the starting point for an agent's investigation of a production session. These are places an agent already looks, and a session link taken from any of them is what the agent is given. That is how the Claude marketplace listing for Subtext, the session replay product built for agents, describes its use.